**Whom do we email after changing the operator?**

*Mixed setup: a few customers run sandboxed agents with their own tokens, and we bill the rest with our service account's credential. We just selected a different operator. Who needs to act?*

Only the first group. After a Linked billing app (beta) gets a different operator service account, the account that bills your linked customers, you link again each customer whose access tokens you use. Customers whom you bill only as the operator service account need nothing more.

Two things come first on your side: your back end must authenticate as the new operator, and that account must be a member of the app's default workspace. This applies to a change. If the earlier operator was archived, every customer has to link again.